Late in the month, a recruiter tags @Claude in her Slack channel to prepare a batch of role summaries, and Claude turns the task down. She wonders what happened, and whether earlier results might have been quietly truncated for the same reason.

She has likely met a spend block in Claude Tag, the Slack integration in beta on the Team and Enterprise plans. When work would go over a spend limit, Claude Tag declines it; the work is never silently cut short. As a blocked user, she can request more from her admin without leaving Slack. The alert also states the cause, saying whether the limit or the available balance produced the block. A Primary Owner or Owner controls Claude Tag spend from the usage settings in the admin console.